**Q: I was browsing Anthropic's knowledge-work-plugins repo and came across something called a "run sheet format" under payroll-prep. What is that file for?**

It is a reference file for the payroll-prep skill, which belongs to Anthropic's Small Business plugin in the `anthropics/knowledge-work-plugins` GitHub repository. The file, `small-business/skills/payroll-prep/reference/run_sheet_format.md`, defines the payroll run sheet, the document a small business owner looks at before saying yes to a payroll run. It lays out a block for each person, a totals block, a variance line comparing the run with the prior period, a cash line, a closing approval question, and the output formats. The file's one-line description of the sheet is "What the owner looks at before saying yes."